**I went looking in the Compliance API for edits people made in Claude Docs and found nothing. Am I querying it wrong?**

The gap comes from a current limitation of Claude Docs. Activity that happens inside a doc, such as edits and comments, isn't recorded in the Compliance API yet, so those events won't be there to find. Separately from that API, Claude Docs attributes every change to whoever made it, whether that was a person or Claude. The Artifacts admin guide for Team and Enterprise plans covers the Compliance API in more detail.